A typo noticed early in an Enterprise Frontier Safeguards (EFS) setup can be repaired by starting over. As long as "Test setup" has not passed, remove the CloudFormation stack and its unused bucket, then deploy again with the correct `RoleDigest`. Once past that point, Anthropic's access to the bucket ends if `BucketName`, `OrganizationId` or `UserProfileId` is altered. For ordinary updates, omitting a parameter does not pick up a new value from the file. The old one persists, so rerun the command with its `--parameter-overrides`.